One C++ codebase has to serve Windows, macOS and Linux for Ibrahim's webinar startup, and the Windows edition offers audience Q&A. He wants that feature kept on Windows without the other builds touching it.

For apps on the Zoom Meeting SDK, the singleton hierarchy guide in the partner-built Zoom plugin, in Anthropic's knowledge-work-plugins repository, advises cross-platform developers to put `#if defined(WIN32)` guards around access to Windows-only controllers. The reason is availability: the guide counts 20 controllers that exist only on Windows, and the Q&A controller is one of them.

```cpp
#if defined(WIN32)
IMeetingQAController* qaCtrl = meetingService->GetMeetingQAController();
if (qaCtrl) {
    // Windows-only Q&A work
}
#endif
```

Here `meetingService` is the app's `IMeetingService` pointer. The `nullptr` check matters too, since controllers return `nullptr` outside a meeting. The 15 cross-platform controllers, such as `IMeetingAudioController`, are available on Windows, macOS and Linux.